**For debugging I want to group sessions by the agent they came from. Do sessions created with overrides get some new anonymous agent ID that breaks this?**

They keep the base agent's identity. When you create a Claude Managed Agents session with `agent_with_overrides`, the form that replaces parts of an agent's configuration for one session, the response's `agent` object has an `id` and `version` that still identify the base agent. Grouping on those two values works.

The rest of that `agent` object reflects the configuration after overrides. If you replaced the model with `claude-opus-5-6`, the response shows that model beside the base agent's `id` and `version`. Overrides neither modify the agent resource nor create a version, so two sessions with the same `id` and `version` can still have different configurations.